Leilani maintains a Claude Code plugin that has grown real program code: a small server, a logger that several parts reuse, and different settings for production and staging. None of it is a command or an agent, and she needs somewhere to put it.

Three root directories in enterprise-devops handle this. The sample plugin comes from the advanced example of the plugin-structure skill, part of the plugin-dev plugin in Anthropic's anthropics/claude-plugins-official repository.

`servers/` bundles the plugin's own MCP server code in kubernetes-mcp, terraform-mcp and github-actions-mcp folders. `lib/` holds shared code in `core/` (logger.js, config.js, auth.js), `integrations/` (slack.js, pagerduty.js, datadog.js) and `utils/` (retry.js, validation.js). `config/` is split into `environments/`, with production.json, staging.json and development.json, and `templates/`, with deployment.yaml and service.yaml. Leilani's logger would fit in `lib/core/`.